**License of the Anthropic SDK for Rust**

The Anthropic SDK for Rust, the public beta `anthropic` crate, is licensed under the Apache License, Version 2.0. That license covers the SDK software. It does not set the terms for the service that the SDK connects to: use of the Claude API is governed by your agreement with Anthropic, even when every request goes through the Apache-licensed crate.